Wen maintains a mod, an extension that reacts to Claude Code events through hooks. Her character counter went stale whenever someone pressed undo or pulled up an old prompt from history. She also wanted to adjust the instructions given to agents launched by a workflow, but her hook could only block them.

Claude Code 2.1.300 (October 14, 2026) covered both cases. It added the `prompt.change` mod hook, which is raised when the prompt box's text changes without a typed edit: a recalled history entry, a clear, an undo, or a plugin's fill. Wen can refresh her counter from that hook.

The release also extended the `agent.spawn` mod hook so that it can rewrite a workflow agent's `prompt` and `model`. Before 2.1.300, that hook could only refuse workflow agents.